Consider a Google Cloud project that traces Messages API requests to Claude today and plans to trace Managed Agents sessions later. The first need is met by both offerings of Claude Models on Google Cloud, because Anthropic managed and Google managed each support OpenTelemetry for the Messages API on all models. The second need separates them. Google managed has no Managed Agents entry, so the offering that lists both APIs is Claude Models on Google Cloud (Anthropic managed).